A junior on a government bond desk has been asked which bond is likely to be delivered into a futures contract, and what financing rate the gap between the bond and the future implies. He has done the calculation only once before.

The LSEG Financial Analytics Plugin, a partner-built plugin in Anthropic's `anthropics/financial-services` repository, handles this with:

```
/analyze-bond-basis
```

The command analyzes bond futures basis with CTD (cheapest-to-deliver) identification and the implied repo rate. CTD identification answers the delivery question, and the implied repo rate answers the financing question. The domain knowledge comes from the plugin's `bond-futures-basis` skill, which covers CTD mechanics, basis calculation, implied repo and delivery options. To run the command he needs access to the LSEG MCP Server with valid credentials, along with LSEG data entitlements for the relevant product offerings.